The MakeBox for Etsy plugin does not handle the connection to a seller's Etsy shop. According to its listing in the Claude plugin marketplace on claude.com, the shop is connected in MakeBox, never through the plugin. What the user does after installing the plugin is sign in to MakeBox once.